**Q: I have to show our roadmap to leadership and don't want to get pinned to exact dates. I've heard Now/Next/Later is the format for that. Does the roadmap-update skill agree?**

It agrees. The roadmap-update skill in Anthropic's Product Management plugin says that Now/Next/Later, which sorts work into committed, planned and directional groups, is especially good for communicating externally or to leadership "because it avoids false precision on dates." The skill also calls it "the simplest and often most effective roadmap format," and its guidance on when to use it is "Most teams, most of the time." By contrast, the skill says that a timeline or Gantt view is not good for external communication, since it creates false precision expectations.